A reviewer about to approve a session's work worries that the changes pane, pausing on a slow repository, has missed Claude's last few edits. In Claude Code's diff mod, the `/diff` plugin, the pane waits after a slow fetch before reading again. Changes that arrive during that wait are read when it ends, so an open pane still ends on the latest state.

Some actions skip the wait: opening the pane, `/diff`, switching the comparison base, `/clear` and `/resume`. They still queue behind a fetch that is already running.

An open nobody asked for, such as the pane opening by itself after the session's first edit, is treated differently. It skips the wait only on its first ask. Later asks hold until the wait ends, and then one of them runs.